Staff at a library sometimes see a quiet terminal while their cataloguing assistant imports thousands of records. The developer logs the raw responses and finds words from Claude that never reached the screen.

The assistant uses async tools on the Claude Messages API. The slow import is answered with `status: "running"`, and Claude can tell the user what's happening while it runs. The display code comes from the sample Python loop based on the tutorial "Build an async tool loop", and that loop prints only `text` blocks. Text that comes back as a `thinking` block isn't shown to the user.

Nothing is lost from the history, because the loop stores each response's whole `content` in `messages`. The gap is in the printing step, which is the code to revisit when deciding which of Claude's text the staff should see.